An architecture firm's IT lead wants a weekly email with before-and-after lines, such as "Accepted risk to Completed", for each security sign-off edited in the firm's Claude organization.

Two fields in the Compliance API's Activity Feed supply this. On an `org_security_control_attestation_updated` activity, `status` is the value of the attestation, the sign-off saved for a control on the Security posture page:

| `status` | Meaning |
| --- | --- |
| `completed` | Completed; also Reviewed on an information-only control |
| `accepted_risk` | Accepted risk |
| `control_failed` | Attested as Failed |

`previous_status` holds the value before the change, drawn from the same three. Each field can be missing. `status` is absent when the attestation was cleared, and `previous_status` is absent when `action` is `attested`, which means the control had no attestation. The email can print "none" on whichever side is empty. Its label for `completed` should allow for Reviewed as well.